**Do I have to manage beta headers myself for Claude Managed Agents?**

*I've just started with Managed Agents on the Claude API and read somewhere that it isn't generally available yet. Is there some opt-in flag I need to attach to every request?*

Managed Agents is in beta, so its endpoints do require beta headers. A beta header is a value, sent as `anthropic-beta` on raw HTTP, that enables a beta feature for a request. If you use an Anthropic SDK, it sets the required headers automatically on Managed Agents calls, so creating an agent or starting a session needs nothing extra from you.

One case needs manual work. Listing a session's files through `client.beta.files.list` with a `scope_id` filter requires you to pass `managed-agents-2026-04-01` explicitly.